**A small helper that doesn't need the whole rulebook**

Lars has a Claude Code helper that only summarizes log files. His project's instruction files are long and concern code style, which is irrelevant to logs, and he has been renaming them temporarily to keep them out.

Claude Code has a field for this. A custom subagent, an assistant with its own prompt and context window, normally loads the CLAUDE.md instruction files at startup. Setting `omitClaudeMd: true` in its frontmatter, or in the `--agents` JSON, launches it without the user, project, and local CLAUDE.md files:

```yaml
omitClaudeMd: true
```

Managed policy files still load, and they are the only CLAUDE.md files such a subagent starts with. When the definition itself comes from managed settings, it loads none at all. Lars adds the line to his log summarizer and leaves his files' names alone.